A connected Claude Code session on v2.1.286 or later may lose its remote connection at its next policy refresh, a check that runs roughly hourly. The disconnect is therefore not simultaneous across sessions; every one drops when it next reloads the organization's policy. This is what follows when an Owner on a Team or Enterprise plan disables Remote Control in Claude Code admin settings.